Three scopes grant read access to a Claude Enterprise organization's Plugin list: `read:plugins`, `read:org_audit` and `read:compliance_org_data`. The first two belong on an Admin API key, and either one is enough. The third belongs on a Compliance Access Key and is refused whenever the Compliance API is not enabled. These are the credentials for List Plugins in the Claude API (`GET /v1/organizations/plugins`), part of a Plugins API that Claude Platform (Claude Console) organizations and organizations with HIPAA readiness enabled cannot use.